**Building a large system with Claude Code in steps**

Better results come from starting simple and improving in stages than from specifying everything at the outset, Anthropic says: "Create a simple user login form," followed by "add input validation," then "implement password strength requirements." A request like "build a complete e-commerce system" should likewise become a series of Claude Code prompts with one clear objective apiece, covering the database schema, the product catalog API and the shopping cart in turn. Anthropic's guide on scaling agentic coding calls these practices "Learn incremental refinement" and "Break complex tasks into focused commands."